An `https://` prefix is worth checking when the setup component of a Claude Platform MCP tunnel (research preview) cannot exchange its OIDC JWT on Helm. Your federation rule may list the audience as `https://api.anthropic.com`, whereas the chart's default is the scheme-less `api.anthropic.com`. To match the rule, override the default through the chart setting `api.wif.audience`.